**Q: When Claude for Manufacturing updates one sourcing event, does it rewrite my whole Open work page? I keep other things there.**

It doesn't. The supplier-quote-request skill keeps one `###` heading per sourcing event inside the `## Sourcing events` block on the Open work page, and it replaces that single entry in place with this command:

```
put --block "Sourcing events" --entry <event id>
```

The event id, such as `SRC-2026-10-14-PN-4471-B-BO` in the skill's example, picks out which entry changes. Every other block and every file on the page stays as it was.